By default, a Claude Enterprise organization calling the legacy `GET /v1/organizations/analytics/user_cost_report` gets 20 rows, ranked by `amount` from highest to lowest. A page size anywhere between 1 and 1000 is requested with `limit`. Ranking by `list_amount` instead is done with `order_by`, and lowest-first sorting comes from switching `order` from `desc` to `asc`. To fetch further results, copy the opaque `next_page` value from one response into the `page` parameter of the following request.